"Accessing Claude with the API" is the opening module of the Claude Academy course "Building with the Claude API". Its eight lessons, in order, are Accessing the API, Getting an API key, Making a request, Multi-Turn conversations, System prompts, Temperature, Response streaming and Structured data. A quiz on accessing Claude with the API follows the last lesson and closes the module.